On the task board of a team building a museum-conservation Q&A tool sits a ticket: "Claim the discount when a refused request moves from `claude-opus-5` to the backup model." The tool caches a long reference prompt, and nobody can find a parameter to set.

The ticket can be closed if the team uses server-side fallback, the beta Claude API feature (header `server-side-fallback-2026-07-01`) that retries a refused request on another model. The adjustment they have in mind is fallback credit, and the API applies it for them.

To see it, they look at the fallback attempt's entry in `usage.iterations`. The credit shows as cache reads in place of cache writes, meaning tokens under `cache_read_input_tokens` that would otherwise be under `cache_creation_input_tokens`. Forecasts shouldn't depend on it, because the credit can be zero, and a turn that sticky routing served gets none.